The quote-build skill of Claude for Manufacturing treats the sensitivity of rates as a question of storage and audience. Rates are not kept secret from the skill itself. It multiplies the burden rate by hours and shows it on the internal cost-basis sheet, because the estimator has to be able to defend the quote. The customer-facing quote never carries the rate. Claude is also told never to restate it unprompted in conversation, and to confirm it by name and not by value if it must be mentioned at all.